**Where the rationale in `vN/change.md` comes from**

A hill-climbing round that needs analysis leaves a brief justification in `vN/change.md`, naming the particular eval traces behind the proposed edit to the Claude-powered app. Those traces were found by starting from scores on the train cases. Typical routes include looking for cases that have not moved over several rounds, comparing weak scorers against strong ones, checking how metrics correlate, and ordering cases by the metric being targeted. The score scan, the reading and the proposal are the work of the analyzer subagent.